A firmware developer lets an agent edit his project on Windows but wants one subfolder of reference builds left alone. He spots a possible hole: with write access to the enclosing folder, might the agent rename or delete the protected one from above?

Anthropic Sandbox Runtime (srt), whose Windows support is alpha, accounts for this.

```json
{
  "filesystem": {
    "allowWrite": ["C:\\project"],
    "denyWrite": ["C:\\project\\golden"]
  }
}
```

An entry in `filesystem.denyRead` or `filesystem.denyWrite` becomes an inheriting DENY access control entry (ACE) on the target, plus an inheriting `FILE_DELETE_CHILD` DENY on its parent. The `allowWrite` grant on the working tree also withholds `FILE_DELETE_CHILD`. Together, the two measures stop the sandboxed process from renaming or deleting a denied path via its parent directory.